**`tool_use_id`: linking a result to a Claude tool call**

`tool_use_id` is the field of a `tool_result` block that holds the `id` of the corresponding `tool_use` block, the block in which Claude called a client tool that your code runs. The `tool_result` travels in a `user` message of the next Claude Messages API request, with the tool's output in `content`.

```json
{
  "role": "user",
  "content": [
    {
      "type": "tool_result",
      "tool_use_id": "toolu_01A09q90qw90lq917835lq9",
      "content": "15 degrees"
    }
  ]
}
```